**Which caps apply where in Claude Tag? I can't tell if group DMs are handled like channels.**

Both bill to your organization's usage balance, and both fall under the spend limit, the monthly cap on how much of that balance Claude Tag can use. The second cap is what differs.

For work in a Slack channel, the extra cap is any per-channel limit set for that channel. For work in a group DM, the extra cap is the **Default spend limit**, which applies to each group DM. So channel work is bounded by the spend limit plus per-channel limits, and group DM work is bounded by the spend limit plus the **Default spend limit**.